**The restricted sandbox error in fallback credit**

`fallback_credit_token: cannot be redeemed from a sandbox with restricted network access; retry without it` is returned when the code that sent a retry was running in a sandbox with limited networking. It is a 400 `invalid_request_error`. The token in question is the one that a refusal provides under fallback credit, a Claude Platform beta enabled with `fallback-credit-2026-07-01`. From such a sandbox the token can't be redeemed, and the fix is to send the retry with no token.